Seven live trace targets and three switched-off leftovers from old experiments fill the settings page of a real-estate listing writer built on Claude. The developer wants to add one more for a new dashboard and counts only the seven.

The correct count is ten, which is the ceiling. A Claude organization can have 10 OpenTelemetry destinations (OTLP endpoints that receive spans from the Claude API), and disabled ones count toward that limit. To make room, delete a leftover: click it on https://platform.claude.com/settings/opentelemetry with the **Workspace** filter showing **All**, then pick **Delete** in the **More actions** menu.

A separate destination for each workspace isn't needed. You can select up to 1,000 workspaces for a single destination, or choose **All** to cover every workspace in the organization, including those created later.